# Questions and Answers: Automation Scripts in webapp-testing

These questions concern the webapp-testing skill in Anthropic's anthropics/skills repository, which has Claude test local web apps with Python Playwright scripts and a server helper named `scripts/with_server.py`.

**Can the helper start a backend and a frontend together?**

Yes. Each server gets its own `--server` and `--port` pair, and the command to run follows `--`. The skill's example puts the backend on port 3000 and the frontend on port 5173:

```bash
python scripts/with_server.py \
  --server "cd backend && python server.py" --port 3000 \
  --server "cd frontend && npm run dev" --port 5173 \
  -- python your_automation.py
```

**Does `your_automation.py` need code to start the servers?**

No. The servers are managed automatically, so the script contains only Playwright logic.

**What does the skill's sample script do?**

It imports `sync_playwright` from `playwright.sync_api` and opens a `with sync_playwright() as p:` block. Inside, it calls `p.chromium.launch(headless=True)`, creates a page with `browser.new_page()`, visits the app with `page.goto('http://localhost:5173')` and waits with `page.wait_for_load_state('networkidle')`. The automation logic comes next, and `browser.close()` ends the block.

**Once the page has loaded, how can a script see what was rendered?**

The skill shows three ways to inspect the rendered DOM, meaning the document structure of the page:

```python
page.screenshot(path='/tmp/inspect.png', full_page=True)
content = page.content()
page.locator('button').all()
```

A full-page screenshot comes from `page.screenshot`, the page content comes from `page.content()`, and `page.locator('button').all()` gathers every button.